An EKS pod can present a projected service-account token, and AWS also offers STS web identity tokens. On Google Cloud, the metadata server hands out Google-signed identity tokens. With Microsoft Entra ID, the options are Managed Identity via IMDS (the Azure Instance Metadata Service) and Entra Workload ID on AKS. Any of these tokens can stand in for a static key when a workload calls the Claude API directly, by being exchanged for a short-lived Anthropic token through Workload Identity Federation.